Keeping plugins usable in the Claude desktop app, Cowork and the Code tab included, now depends on one organization-level switch for Team and Enterprise plans. If an organization has that switch turned off, plugins are blocked in the desktop app as well. The fix has to come from an owner, who opens Organization settings and turns on Skills; the claude.com changelog points to a Help Center article for the instructions.